`tools_changed` is the kind shared by two preserved-thinking prefix breaks on the Claude API, where an edit to `tools` stops replayed `thinking` blocks from verifying. `tool_set_changed` means a tool was added or removed after the first request, and the `prefix_diff.py` script shows `tools: X added` or `removed`. Its usual origins are a tool listing fetched per request or `tools` mutated after session start. `tool_schema_changed` means identical names with different description or schema text, shown as `tools: X description changed at char N`, and it comes from descriptions or schemas built from templates or state.